The `api.wif` block of the MCP tunnel Helm chart's `values.yaml` (Claude Platform, research preview) holds the Workload Identity Federation identifiers for a programmatic-access install. `federationRuleId` takes the federation rule's ID, which starts with `fdrl_`, and `organizationId` takes the organization ID. Alongside them, `gateway.config.routes` gets one entry per upstream MCP server.

```yaml
api:
  wif:
    federationRuleId: "fdrl_..."
    organizationId: "00000000-0000-0000-0000-000000000000"

gateway:
  config:
    routes:
      search: http://search-mcp.internal:8080
```